**Gmail connector for Claude: which tools find and read mail?**

Three of the tools in the Claude marketplace's Gmail listing cover finding and reading mail:

- `search_threads`
- `get_thread`
- `get_message`

A thread is a whole email conversation, and a message is a single email. Two of the three names refer to threads: `search_threads` is the search tool and `get_thread` is the retrieval tool. The third, `get_message`, refers to an individual message. These tools line up with the listing's description of the connector, which says that Claude can search through your messages and read entire email threads to give you context.